**Review checklist: five anti-patterns in plugin settings scripts**

The plugin-settings reference in Anthropic's plugin-dev toolkit names five mistakes to avoid in bash scripts that handle a Claude Code plugin's `.claude/plugin-name.local.md` settings file.

**Hardcoded paths.** A script should not name a location inside one user's home directory. The good form is relative.

```bash
# BAD
FILE="/Users/alice/.claude/my-plugin.local.md"
# GOOD
FILE=".claude/my-plugin.local.md"
```

**Unquoted variables.** Look for `echo $VALUE` and replace it with `echo "$VALUE"`.

**Non-atomic updates.** Editing in place with `sed -i` can corrupt the file if the process is interrupted. The safe method writes the new contents to a temporary file and then moves it over the original.

```bash
TEMP_FILE="${FILE}.tmp.$$"
sed "s/^field: .*/field: $NEW_VALUE/" "$FILE" > "$TEMP_FILE"
mv "$TEMP_FILE" "$FILE"
```

**No default values.** If a field is missing from the frontmatter, the variable holding it is empty, and a numeric test such as `[[ $MAX -gt 100 ]]` fails. Setting `MAX=${MAX:-10}` beforehand gives the variable a usable value.

**Ignored edge cases.** The YAML frontmatter of the file sits between `---` lines, and the markdown body follows. The sed range command below assumes there are exactly two of those markers. The awk command is the recommended way to pull out the body, because it handles `---` lines that appear in the body text.

```bash
# BAD: Assumes exactly 2 --- markers
sed -n '/^---$/,/^---$/{ /^---$/d; p; }'

# GOOD: Handles --- in body
awk '/^---$/{i++; next} i>=2'  # For body
```